# How the bar-prep-questions skill explains a multiple-choice answer

The law-student plugin in Anthropic's claude-for-legal GitHub repository includes a skill, invoked as `/law-student:bar-prep-questions`, that generates bar practice questions. Its MBE mode takes its name from the Multistate Bar Examination, the multiple-choice portion of the traditional UBE bar exam.

After each answer, the skill instructs Claude to reveal the correct choice and justify it by stating the rule and applying it. Every wrong choice gets its own line, naming the rule that choice tests and why it fails on these facts. A single-line takeaway follows. The template reads:

```markdown
**Correct: C**

**Why C:** [the rule + application]

**Why not A:** [what rule it's testing and why it's wrong here]
**Why not B:** [same]
**Why not D:** [same]

**Rule to remember:** [the one-line takeaway]
```

Beneath the takeaway sits a citation check. It tells the student that the rules and any cases in the explanation "were generated by an AI model and have not been verified." It also warns that AI-generated rule statements "are sometimes wrong on elements or confused across jurisdictions." Before memorizing a rule for the bar, the student is directed to compare it with a prep course outline or a jurisdiction-specific source.

The citation check is part of the standard template, while a second safeguard targets particular rules. Claude is told never to state a rule it is unsure of without marking it `[UNCERTAIN]` or `[VERIFY]`. A student who sees either flag should check the cited rule against their prep course before relying on that question. The skill gives its reason in one sentence: "A wrong rule I state confidently is a worse study session than one I skip."